Dana reviews tooling for a robotics firm whose developers use Claude Code on Claude Enterprise. The organization already forces sandbox mode with `sandbox.enabled` set to `true`. Her remaining question is how to stop any command from running outside that sandbox.

The setting she needs is `sandbox.allowUnsandboxedCommands`. With the value `false` in Claude Code managed settings, it blocks unsandboxed command execution. Managed settings hold the highest priority, so a developer's `~/.claude/settings.json` or a repository's `.claude/settings.json` cannot override the value.

Dana has to put it in the channel that is actually active. Server-managed settings come from the admin console, and endpoint-managed settings are deployed to devices by IT. The two do not merge: server-managed settings are checked first, and if they deliver any keys at all, endpoint-managed settings are ignored entirely. Running `/status` in Claude Code shows which managed source is active.